**WebFetch deadline errors in Claude Code**

A WebFetch download in Claude Code that hasn't finished after five minutes, counting any redirects, fails with a deadline error. Five minutes (`300000` milliseconds) is the default of the environment variable `CLAUDE_CODE_WEBFETCH_DEADLINE_MS`, available in Claude Code v2.1.268 or later. Raise the number to give slow pages more time, or remove the overall bound by setting zero:

```bash
export CLAUDE_CODE_WEBFETCH_DEADLINE_MS="0"
claude
```

Write the number in plain digits. Claude Code stays at the five-minute default if the value is a decimal or is spelled in any other way.